Schema-mismatched output followed by a refusal can end server-side fallback, the Claude API beta that retries refusals on another model. This applies with or without streaming when the requested or a fallback model is later than Claude 5.5. If the mismatched output was a tool call, the refusal has no fallback credit token, the token used for your own retry. If it was JSON output, redeeming the token can return a 400 error. Resend without the token only when no server tool ran. Otherwise return the error to your caller, since a retry runs and bills the tool again.